**Does this setup run need a token?**

Whether a token is involved determines what you type when rerunning MCP tunnel setup for Claude Enterprise on Docker Compose. A required or newly issued setup token gets pasted at a prompt, exported as `API_TOKEN` and handed to the container. From the first host's deployment directory, the shell commands are:

```bash
(
  printf 'Setup token: '; read -rs API_TOKEN; echo
  export API_TOKEN
  docker compose run --rm -T -e API_TOKEN setup </dev/null
)
```

Runs that need no token, such as those with your own certificate authority (CA), skip the prompt and use only `docker compose run --rm -T setup`.